**Can message content alone cause `thread_not_found`?**

*Same API key, same workspace, thread only seconds old, previous response finished. Still a 404. I've shipped on the Claude API for a while, and I want to know whether what's inside the messages can trigger this.*

It can. A continue request on a message thread (beta, header `message-threads-2026-08-12`) can return `thread_not_found` when its new messages add something that the stored conversation can't take. The first image in a conversation that had no images is one example.

Compaction is another trigger. The error occurs when the previous response contains a `compaction` block, or when the new messages contain a `compaction` block that has a summary. The response won't name the cause. The general recovery is a new create request carrying the full conversation, including the new messages, with `system` and `tools`.